A product lead at a startup that builds an AI agent faces the same puzzle whenever a newer model comes out: how to tell whether switching will help her agent, and how to get the full benefit if it does. The Claude Startup Webinars series listed a session aimed at that subject, titled "Evals for AI Agents: How to Get the Most Out of Every New Model", for November 9, 2026.

Evals, short for evaluations, are one of the topics the series names as something startups are working through. Claude Startup Webinars are live monthly sessions for Claude Startups members, where the Anthropic team and partners present briefly and then take live questions. If her company is a member, the November 9, 2026 listing is the one whose title matches her problem.